**Q: I'm new to engineering management. When Anthropic's AI-native SDLC playbook says "SDLC," what does it mean, and who normally does what?**

The playbook, dated August 21, 2026, defines the software development lifecycle (SDLC) as the process that takes software from idea to production. It says most organizations run some version of six stages: planning, design, building, testing, deploying and maintaining. Traditionally, each stage is a discrete phase with its own owner. Product managers write requirements, and technical architects turn them into designs. Engineers build the designs, QA teams at regulated enterprises verify the software, release teams ship it, and operations monitors what is running. Documents, tickets and sign-offs carry the work from one phase to the next.